**Reading frame rate, resolution and packet loss in the Zoom Video SDK for Web**

To monitor video in a Zoom Video SDK for Web session, an app can read `data.fps`, the resolution from `data.width` and `data.height`, `data.bitrate`, and packet loss from `data.avg_loss`. Whether the numbers describe outgoing or incoming video depends on `data.encoding`, which is false for received video and true for video being sent. The `data` object arrives next to a `type` field in the payload of `video-statistic-data-change`.

```javascript
client.on('video-statistic-data-change', (payload) => {
  const { data } = payload;
  console.log(data.encoding ? 'send' : 'receive', data.fps, data.avg_loss);
});
```